`ddog` is a helper in the datadog-api skill, part of the datadog plugin in Anthropic's claude-tag-plugins repository. Its `-g` option handles the bracketed query parameters found across many Datadog REST API endpoints, such as these two:

```
page[size]
filter[query]
```

Parameters written with square brackets require either `curl -g` or percent-encoding. The skill's endpoint reference points to the Request setup part of `SKILL.md` for that requirement.